# How to install Claude for Word for yourself and start using it

These steps set up Claude for Word, the Microsoft Word add-in for Pro, Max, Team, and Enterprise plans, for one person.

**1. Check your version of Word.** The add-in runs on:

* Word on the web
* Word on Windows with a Microsoft 365 subscription, Version 2205, build 15202.10000 or later
* Word on Mac, version 16.61, build 22040100 or later

A Mac also needs macOS 13.3 or later. If your macOS version is earlier than that, use Word on the web in a current browser.

**2. Find the listing.** Open "Claude for Microsoft 365" on Microsoft AppSource. The listing goes by that name even though you are installing for Word.

**3. Install.** Select "Get it now".

**4. Sign in.** Open Word, activate the add-in, and sign in with your Claude account.

## First tasks to try

Select a paragraph and ask for a change, such as "Tighten this paragraph and drop the passive voice." Claude for Word edits the selected text and keeps the styles, numbering, and formatting around it intact.

Open a template and have Claude fill it. The drafted content picks up the heading and paragraph styles that your document uses.

Open a draft that has reviewer comments. Claude can go through the comment threads, edit the anchored text (the passage that each comment is attached to), and reply in the thread with what it changed.

Open an agreement that the other side has marked up. Claude can summarize these counterparty redlines and flag the revisions worth pushing back on.